**Curious about this matchup: frontier model at its lowest tested effort against Opus at `high`. Who wins?**

The frontier model won on Anthropic's internal defect-search benchmark (130 planted defects, about 22 million tokens of Python, Claude Managed Agents, no subagents). Claude Fable 5.2 at `low` effort had a mean F1 of 0.866 for $357 USD per run. That was 1.6 points above Claude Opus 5.5 at `high` (0.850, $236 USD), with a 95% interval of 0.3 to 2.9, for 1.5 times the cost.

Raising Claude Fable 5.2 to `high` brought 0.909 for $563 USD, a lead of 5.9 points over Claude Opus 5.5 at `high` for 2.4 times the cost. The Claude Fable 5.2 runs took place November 3 to 4, 2026, before its release.